Enterprise-managed authorization folds the management of Model Context Protocol (MCP) access in Claude into the same workflow that governs the rest of an admin's stack. Admins provision once, scope by group, and manage revocation through the identity provider (IdP). Anthropic says that because access runs through the IdP the organization already trusts, connectors fall under the same security and access controls as everything else, rather than being a separate surface to monitor.